On Google Cloud (Anthropic managed), the Validate External Key endpoint of the beta organization API is reached through `claude.googleapis.com`. Authentication uses a gcloud application-default access token rather than an Anthropic API key:

```bash
curl https://claude.googleapis.com/v1/projects/$ANTHROPIC_GOOGLE_CLOUD_PROJECT/locations/global/claudeOrganization/invoke/v1/organizations/external_keys/$EXTERNAL_KEY_ID/validate \
    -X POST \
    -H 'Content-Length: 0' \
    -H 'anthropic-version: 2026-10-21' \
    -H "Authorization: Bearer $(gcloud auth application-default print-access-token)"
```

The request is an empty-body POST that checks the key's config against the customer's KMS.